**MCP tunnels: what they connect**

MCP tunnels connect Claude Managed Agents to Model Context Protocol (MCP) servers that sit inside a private network, and they do so without exposing those servers to the public internet. Through a tunnel, internal databases, private APIs, knowledge bases and ticketing systems become tools that agents can call. Anthropic announced MCP tunnels on May 19, 2026 in research preview, with access by request.